**Can Telemetry headers be enforced in Claude for Government?**

Some Claude for Government settings stop displaying their value once it has been saved, and Telemetry headers is one of them. Having a concealed value does not keep such a setting from being enforced. The ability to enforce this kind of setting was added in release 2026.09.16.1, and the place to do it is the Admin Console.